A platform engineer named Grace has drafted a plan for her team's agent product: stand up a secrets database for customer tokens, fetch the right token on every request, and build a log to work out afterwards whose behalf each action was on.

Much of that plan is covered by vaults in Claude Managed Agents. A vault is a container of credentials belonging to one end user, registered once and referenced by ID on that user's sessions. It brings three practical results:

- Grace does not run her own secret store.
- Her application does not pass tokens on every request.
- The audit trail is tied to the vault, so she always knows which end user an agent was acting for.

To link that trail to her own records, she stores her internal user ID in the vault's `metadata` when calling `client.beta.vaults.create` in the Python SDK.